Claude Code's four multi-step mechanisms each have a definition and a repeatable part. A subagent is a worker Claude spawns, and the worker definition is what repeats. A skill is a set of instructions Claude follows, and those instructions repeat. An agent team is a lead agent supervising peer sessions, with the team definition repeatable. A workflow is a script the runtime executes, and the orchestration itself is repeatable. Workflows need a paid plan (enabled in `/config` on Pro), Anthropic API access, Amazon Bedrock, Google Cloud's Agent Platform or Microsoft Foundry.